**Lowering output tokens per minute for staging: Console or API?**

*Want to cut output tokens per minute on our staging workspace. Where do I click, and can it be scripted later?*

You can do it either way. In the Claude Console:

1. Open Rate limits at `platform.claude.com/spending/rate-limits`.
2. Choose your staging workspace in the **Workspace** dropdown menu.
3. Click **Edit** next to the model you want to restrict.

Workspace rate limits cover requests per minute, input tokens per minute and output tokens per minute.

For scripting, use the Rate Limits API. It sets workspace rate limits programmatically, and it also reads your current organization and workspace rate limits. If you write a workspace value above the organization's, the API stores it but enforces the lower of the two.